Three nights in, a used-book marketplace has spent more than $20 on its nightly listing-cleanup agent, although the developer entered a limit of `"2000"` and expected everything to stop at that total.

The limit worked as designed. In Claude Managed Agents (beta), the optional `budget` on a scheduled deployment (`Budget` in C# and Go) caps each run separately and is not a cumulative ceiling across runs. The deployment copies the cap onto every session it starts. The amount is in cents, so `"2000"` allows up to about $20 USD on every run, and three nights can reach about $60.

Each started session behaves like any other budgeted session: it pauses with `budget_reached` once its own list cost reaches the cap. To plan monthly spending, the marketplace should multiply the per-run cap by the number of scheduled runs and choose the amount accordingly.